**Q: Found a Claude Code scheduled run in our Compliance API remote session results. Thought those were always excluded?**

They are mostly excluded, with an exception. The remote session list in the Compliance API (available to Claude Enterprise organizations) omits most runs of Claude Code cloud scheduled tasks. It can still return one when that run belongs to a project in the new projects experience.

This fits the scope of the remote session endpoints, which return sessions in the new projects experience wherever they run. Check whether the run you found belongs to such a project. One returned run doesn't mean that the list covers your organization's other Claude Code cloud scheduled task runs, since most of those remain missing.